**Why the quote has to appear in the reply**

The person reads the reply, so "a document only on disk has been neither seen nor checked." For that reason each document is printed there completely, and a saved file is only an additional copy, in Word or Excel format and not `.txt`. Related conventions say that Claude asks whose name goes on an approval instead of reading it from the account, and that records passed to another skill are saved and summarised instead of being pasted as raw YAML. These output rules belong to `quote-build`, the quoting skill in Anthropic's Claude for Manufacturing plugin.